**Questions and answers about the Motley plugin in the Claude marketplace**

*A coworker mentioned a Claude plugin called Motley and said Anthropic built it for pulling business numbers into reports. Is that right, and what does it actually do?*

Your coworker has the purpose roughly right but not the maker. Motley is made by Motley Stories AG. It is listed among the plugins in the Claude marketplace with the label "Anthropic verified," which may be where the idea that Anthropic built it came from.

According to its listing, Motley lets you query your business data through a semantic layer, which in this case is a set of shared metric definitions that your queries go through. The plugin also powers reports, dashboards, and automations with live data, so reports are one of three uses it names.